**I thought whatever a Claude Code mod attaches at `prompt.submit` gets sent as a system message. Is that still how it works?**

Not since Claude Code 2.1.318. That release changed the behavior so that what a mod attaches at `prompt.submit` stays in the user's turn rather than going out as a system message. If you built your mod on the earlier assumption, expect the attached content to sit in the user's turn from 2.1.318 on.

The same release made a second change for mods. When Claude Code writes mods in a session and asks whether to turn them on, it now keeps a record of the answer you give.